**Q: Best format for reference material in a skill? I was going to attach our style notes as a Word doc. Claude Desktop, Claude for Government.**

Use text if the layout isn't important. In Claude Desktop for Claude for Government, Claude reads text files (`.md` or `.txt`) in a skill without **Advanced file analysis in Chat**, the feature that it needs in Chat to open Word, Excel, and PowerPoint files.

For style notes, where the words carry the meaning, saving them as a `.md` or `.txt` file removes the dependency on that feature. If you keep the Word version because its layout matters, Claude in Chat will need **Advanced file analysis in Chat** to open it.